`mcp_tool_use` blocks that you send back to Claude Sonnet 5.6 carry a `server_name` (Java, PHP: `serverName`; C#, Go: `ServerName`), and renaming an MCP connector server mid-conversation means updating it in each one. That rewrites earlier turns, which returns errors by default. Send the `thinking-binding-controls-2026-08-01` beta header and use `"drop_block"` until the conversation ends:

```json
{
  "thinking": {
    "type": "adaptive",
    "block_binding": { "prefix_mismatch_behavior": "drop_block" }
  }
}
```

The API then drops the failing thinking blocks. This setting is a stopgap, since dropping blocks can raise output tokens.